**Design note: where data lives for an Azure-hosted Claude deployment in Microsoft Foundry**

*Context.* Our service will call Claude through Microsoft Foundry with the "Hosted on Azure" option. It is the option recommended for most workloads, and it offers some Opus, Sonnet and Haiku models under either the Global Standard or the US Data Zone Standard deployment type. This note records the storage locations so that the architecture description is accurate.

*Prompts and completions.* Anthropic processes both on Azure infrastructure for deployments hosted on Azure.

*Retained content.* Whatever content is retained is stored on Azure infrastructure too. That category includes content that Anthropic's safety systems flag for Anthropic to review, so flagged material stays on Azure while Anthropic is the reviewer.

*Operational data.* This is data that contains no prompts or completions, and it is stored on Anthropic's systems outside Azure. Examples are safety classifier scores, identifiers, and usage and billing data.

*Wording for our architecture description.* The sentence "all data stays on Azure" would be wrong. A correct version says that prompt and completion processing and retained content are on Azure, and that operational data without prompts or completions is held on Anthropic's systems.

*Terms.* Anthropic's role is that of an independent processor for Microsoft. As customers using Claude through Foundry we fall under Anthropic's data use terms (https://www.anthropic.com/legal), and the safety and data commitments come from Anthropic.

*Scope.* The storage locations above are stated for deployments hosted on Azure. They should not be copied into a description of a deployment that uses the "Hosted on Anthropic" option.